**Q: Where does Claude Code keep the definitions for subagents I create myself, and what can I set for each one?**

Custom subagents, the reusable specialists you define once, live as markdown files in one of two places:

```
.claude/agents/
~/.claude/agents/
```

The first location is project-level and shared with the team. The second is user-level and available across all projects. According to Anthropic's April 2026 guide to Claude Code subagents, each custom subagent gets its own system prompt and tool permissions, and it can optionally have its own model.